**We run Claude Code through Amazon Bedrock. Which renderer do our developers get by default?**

Bedrock sessions don't fetch feature flags from Anthropic. The same holds for Google Cloud's Agent Platform, Microsoft Foundry, and sessions with telemetry turned off. For these, Claude Code checks two things in order. If it has stopped offering the startup dialog (the prompt suggesting a switch to fullscreen) on that machine, the session starts in the classic renderer. If not, and the machine's first Claude Code launch ran v2.1.239 or later, it starts in fullscreen rendering, a research preview. Anything else gets classic. Higher-priority conditions, such as `CLAUDE_CODE_NO_FLICKER`, a saved `tui` setting or screen reader mode, override these defaults.